**We're thinking of rolling back to a much older plugin version because it reads `contained`, lower than the current one. Can I trust that label?**

Not fully. `reach` is the Claude Enterprise Plugins API's summary of how far a version reaches on members' machines and beyond, and the server normally works it out at the moment the version is stored, using the rules in force then. An older version's value can therefore understate its actual reach, and comparing it with a recent version's value may compare two sets of rules.

To see what the old version holds, download its files for review before you roll back:

```
GET /v1/organizations/plugins/{plugin_id}/versions/{version}/content
```